Agreement on one way of writing ports is what the openshell-policy project asks of NVIDIA OpenShell's gateway and prover. In OpenShell 0.1.2 the gateway's policies held `port` and `ports` together, which the prover would not accept. Either the gateway could output just one of them, or the prover could allow a `port` that equals the only element of `ports`. In the meantime the project in anthropics/claude-quickstarts converts policies to a single form itself and turns away any rule where the two values conflict, in `src/agentpolicy/convert.py`.